A key that Amara's data team knew under one label now appears under another, and a second one seems to have been switched off. As the team's lead, she wants to see what each looked like before the change.

In the Compliance API feed at `GET /v1/compliance/activities`, renaming, activating or deactivating an admin API key produces an `admin_api_key_updated` activity. Its `admin_api_key_id` identifies the key. The optional `updates` array lists the field-level changes, and each entry has three fields:

- `type`: the field that changed, one of `"name"`, `"status"` or `"unspecified"`
- `previous_value`: a string with the value immediately before the change
- `current_value`: a string with the value immediately after it

One entry for a rename could look like this:

```json
{"type": "name", "previous_value": "etl-old", "current_value": "etl-prod"}
```

Since `updates` is optional, Amara's script handles records that lack it.